A hotel group's analyst plans a reconciliation job for half past two every night, local time. A colleague asks what happens on the nights the clocks change.

Scheduled deployments in Claude Managed Agents use standard 5-field POSIX cron (`min hour dom month dow`) at minute granularity, with `timezone` set to an IANA id. Daylight saving time follows the wall clock, meaning literal local time. A time that does not exist during spring-forward is skipped, and a time that repeats during fall-back fires twice. If a missed or doubled run matters, she should avoid 1–3 AM or use UTC. She moves the job to 4 AM:

```
schedule: {type: "cron", expression: "0 4 * * *", timezone: "America/New_York"}
```

To confirm the expression, she reads `schedule.upcoming_runs_at` in the response, which lists the next fire times.